**I never meant to edit anything, so why does the Claude API say I did?**

*Hello! Still learning this. After my calendar tool runs, I send the conversation back and get an error containing `` `thinking` or `redacted_thinking` blocks in the latest assistant message cannot be modified ``. What's it telling me?*

That message, which arrives as a 400 `invalid_request_error`, means your application is changing Claude's thinking blocks somewhere between receiving the response and sending it back. Check every step in your code that handles the assistant message along the way. The repair has two parts, in order:

1. Send the entire assistant message back unchanged, thinking blocks included.
2. Append the `tool_result` block holding your calendar tool's output.